# Troubleshooting interactive connector apps in Claude

An interactive connector shows a connected service's app inside a Claude conversation. These entries cover symptoms related to blocked tools, review status, and device access.

**"Show my open tasks" used to open a board, and now Claude gives no answer.**
One possible cause is that the tool that opens the app is set to **Blocked**. Claude can't use a blocked tool at all, so requests that depended on it may go unanswered even though the connector's other tools still respond. If you blocked the tool yourself, go back to where you chose **Blocked** and select **Needs approval** or **Always allow** instead.

**I'm an Owner on a Team or Enterprise plan, and the connector shows no tools under Organization settings > Connectors.**
Connect the connector with your own account first, then return to the organization settings to set the tool permissions.

**The connector is marked Unverified while its app is open.**
This mark accompanies the Custom label. It tells you that the connector was added by its address, that it did not come from the Connectors directory, and that Anthropic hasn't reviewed it.

**The app can't use my camera or microphone.**
The explanation depends on the device. In Claude for iOS, an app can use the camera and microphone only after you allow it. In Claude for Android, an interactive connector's app can't use the camera or the microphone.